**Worked example: answering a new engineer's first-week questions about Claude Opus 5**

An engineer joins a team whose application runs on Claude Opus 5 through the Claude API and sends four questions. A senior colleague answers each with a short explanation and a link.

*"I tried Claude Opus 5 in the Claude app. Can I see the system prompt it was given there?"* Yes. Anthropic publishes the system prompt that Claude Opus 5 uses on claude.ai and the Claude apps, and the entry is filed under system prompts in the Claude Platform release notes: https://platform.claude.com/docs/en/release-notes/system-prompts/overview#claude-opus-5.

*"Our code says `claude-opus-5`, and I keep hearing about aliases and pinned snapshots. Where are those explained?"* The workings of Claude model IDs, aliases, and pinned snapshots are the subject of "Model IDs and versioning," at https://platform.claude.com/docs/en/about-claude/models/model-ids-and-versions. Note that the ID can differ by platform: Amazon Bedrock's bedrock-runtime uses `global.anthropic.claude-opus-5`.

*"What would one million input tokens cost us?"* At the Claude Opus 5 base rate, $5. Through the Batch API, which is 50% off, the same input costs $2.50. Read from the prompt cache, it costs $0.50, a rate that belongs to this model because cache read pricing varies across models. The Claude Platform Pricing page, https://platform.claude.com/docs/en/about-claude/pricing, carries the complete list, with batch discounts and prompt caching rates.

*"Has Anthropic written up its safety testing of this model?"* It has, in the Claude Opus 5 system card at https://www.anthropic.com/claude-opus-5-system-card. That document covers the model's safety evaluations along with the decisions made about deploying it.

The colleague adds one caution: Claude Opus 5 is a legacy model, and Claude Opus 5.6 is the current Opus model.